# Worked example: adding an advisor from the desktop app

Priya is debugging a recurring test failure with Claude Code in the desktop app, on a Claude subscription, before the deprecated advisor turns off in January 2027. She wants an advisor, a second model that Claude can consult when it gets stuck, and she wants it to be Opus.

Her main model is Fable 5.2, which accepts only Fable 5.2 as its advisor. She runs `/model` and switches to Sonnet 4.6, a main model that accepts Opus.

In a terminal, running `/advisor` alone would open a picker of available advisor models. The desktop app has no terminal picker, so she names the model:

```
/advisor opus
```

Claude Code answers with `Advisor set to` followed by the advisor model's name. The choice goes into `advisorModel` in her user settings and carries over to later sessions, apart from certain cases in which it applies to the current session only.

Because she changed main models in the middle of the conversation, she runs `/compact` to make sure the advisor applies. `/clear` would serve the same purpose.

When Claude chooses to consult the advisor, the advisor receives the whole conversation, with each tool call and its result. It sends back guidance, and Claude applies that guidance before going on.

Once the bug is fixed, she turns the feature off:

```
/advisor off
```

Both commands work the same way in non-interactive mode with `-p`, in the Agent SDK, and over Remote Control.